Halfway through building an Android tool for sales trainers, Oren goes looking for a way to shift a trainee from one role-play group to another and finds no separate move method among the calls he knows. The Zoom plugin's breakout rooms reference explains how the Zoom Android Meeting SDK handles it: call `assignUser` again with the new room's ID, which removes the user from the old room. The same admin helper, returned by `getAdminHelper()` on the breakout room controller, covers the rest of a session. `openAllRooms()` opens the rooms, `broadcastToAll` sends a message to everyone, and `closeAllRooms()` closes them.

```kotlin
admin?.openAllRooms()
admin?.assignUser(userId, roomId)
admin?.assignUser(userId, newRoomId)  // Removes from old room
admin?.broadcastToAll("Please return in 2 minutes")
admin?.closeAllRooms()
```